**Safety Case and Transcript storage is required on Claude Models on Google Cloud**

**Safety Case and Transcript storage**, the Claude Console setting that chooses the bucket for Transcripts and Safety Cases, must have a bucket selected on Claude Models on Google Cloud (Anthropic managed). Without a selection, saving a workspace with Enterprise Frontier Safeguards (beta) fails. The setting is on the workspace's Data retention page, and it can point to the same Google Cloud Storage bucket as **Sealed Safety Data storage**. If the page doesn't show the setting, contact your Anthropic account team before you save.